Requests such as "build a SQL query explorer for my users table" or "create a diff review tool for my PR changes" ask for an interactive HTML explorer. So do "make an interactive concept map for machine learning fundamentals" and "create a playground for button design styles". All four are example prompts for Playground, a Claude marketplace plugin. A user starts its skill with `/playground` and puts the subject to explore right after the command.